The organization endpoint of Claude's Rate Limits API, `/v1/organizations/rate_limits`, is limited to the Messages API and its supporting resources. It belongs to the Admin API, and each entry that it returns is a rate limit group. The groups cover models, the Message Batches API and the web search tool. Limits for other products, Claude Managed Agents among them, are not included. A caller who wants a single kind of group adds the `group_type` query parameter, which restricts the list to one group type.